# Redline: four corrections to a quarterly security report

An analyst drafted a report paragraph about Security posture, the feature in claude.ai Organization settings. The editor marked four sentences.

**Draft:** "Security posture hardens our Claude configuration."
**Correction:** "Security posture compares our Claude settings with Anthropic's recommended security controls and gives each control a result." The feature reports on settings and changes none of them, so it cannot be credited with hardening.

**Draft:** "All Passed controls are implemented."
**Correction:** "Passed controls meet the recommended value, or have an attestation of Completed or Accepted risk in effect." An attestation is a person's recorded statement about a control. When the statement is `accepted_risk`, the control is not in place, yet the result is `passed` on an automatic or manual control for as long as that attestation is in effect. Had the same gap been attested as `control_failed`, the result would read `failed`.

**Draft:** "Attestations verify the controls that cannot be checked automatically."
**Correction:** "Attestations record what a person states." They are not check results, and they are not confined to unchecked controls. Most controls accept one, automatic controls included, regardless of how the check came out.

**Draft:** "The `sso_enabled` result always reflects the live setting."
**Correction:** "The `sso_enabled` result comes from an automatic check of the current value against the recommended value, unless an attestation is in effect." The editor added a footnote for readers who pull results from the Compliance API: an automatic control that is attested as Completed while its check fails is `failed` in the response, so in that one case the attestation does not lift the result.